A greenhouse-automation company has an agent that changes watering schedules through a function on the company's own server. The tool is set to `auto`, a helper from the Python SDK executes the calls, and now and then a call simply waits.

In Claude Managed Agents, that function is a custom tool, and the helper is the SDK's session tool runner, available in Python, TypeScript and Go. The runner executes calls but does not approve them. Each `agent.custom_tool_use` event carries an `evaluated_permission`, and when the value is `ask`, the application's own event loop has to allow or deny the call by sending a `user.tool_confirmation`. The `auto` permission policy can return `ask` too, so tools set to `auto` need this handling as well.

The company should also run the latest SDK, which holds an `ask` until the confirmation is sent. An older one can run every call, even a denied one.